**Latency Optimization sweep: how often the stops would have fired**

The sweep in the Claude Cookbook's Latency Optimization guide (published November 2, 2026) recorded 15,172 agent task runs: 6,893 on Opus 5.5, 2,760 on Sonnet 5.5 and 5,519 on Haiku 5.5. A 60-second timeout would have ended none of them. No task used more than 8 of its 16 allowed calls, and only 1 call reached 16,000 output tokens. These hard limits, called stops, cost almost nothing there while capping how long any user waited.